**Q: I work at a bank and keep hearing that there's an MCP group for finance people. Do I need an invitation, and where do I sign up?**

No invitation is needed. The group you mean is the Financial Services Interest Group (FSIG) of the Model Context Protocol (MCP) community, and it is open to anyone. It brings together participants from regulated financial institutions to identify shared problems with MCP adoption and interoperability and to exchange implementation experience. To join, go to the MCP Contributors Discord and enter the `#financial-services-ig` channel. That same channel is where the group's Facilitators open a thread for agenda suggestions ahead of each meeting, so you can propose a topic or question there once you arrive.